Priyanka builds an agent that helps a bicycle shop answer parts questions. The agent has several custom tools, and she wants links returned by just one of them, a catalogue lookup, to count as pages the agent may open. She needs a way to point at that single tool.

In the Claude Managed Agents beta API, a web_fetch URL source tool filter decides which tools' results contribute URLs that may be fetched, and its type can be "only" or "except". Each tool in such a list is named with a `BetaManagedAgentsWebFetchURLSourceToolReference` object. It has two fields: `type`, which must be "tool_reference", and `name`, a string holding the tool's name. Her entry for the catalogue tool looks like this:

```json
{"type": "tool_reference", "name": "catalogue_lookup"}
```

One object names one tool, so a second tool would need a second object.